The server certificate requirements for a Claude Enterprise MCP tunnel take effect only when you are the one issuing the server certificate. In that case they ask for two files, `tls.crt` and `tls.key`, each PEM-encoded. They also forbid a passphrase on the key. When you don't issue the server certificate yourself, these requirements don't apply to you.